**Browser use tool versus computer use tool: what each one operates**

The browser use tool lets Claude navigate webpages, read them and interact with them, and it does so in a browser that the developer runs. The computer use tool has a different target: it controls desktop computer environments with the Messages API. Both are Claude Platform tools, and the dividing line between them is the environment being operated. Webpages belong to the browser use tool, while a desktop belongs to the computer use tool.